"All information of any kind whether or not marked as confidential" is the kind of overbroad definition an NDA should avoid. Two related problems are a definition that labels publicly available information or independently developed materials as confidential, and an agreement that fails to define the standard exclusions. Each of these points sits under "Definition of Confidential Information," the second screening criterion of the triage-nda skill in the Legal plugin that Anthropic publishes at anthropics/knowledge-work-plugins on GitHub.